**Q: Claude Code says "Remote credentials fetch failed" when I try to connect my phone, and that's all it says. How do I get more detail?**

The message means Claude Code couldn't obtain a short-lived credential from the Anthropic API, which it needs to establish the Remote Control connection. Remote Control is the feature that links claude.ai/code or the Claude mobile app to a session running on your machine.

To see the full error, start a session from your shell with a debug log:

```bash
claude --remote-control --debug-file claude-debug.log
```

Then open `claude-debug.log` and search it for `code-session`. That search leads you to the complete error behind the short message.